Before spending money on a first full evaluation of a library's Claude-powered book-tagging service, a developer would like a cheap way to learn whether the test pipeline is even connected properly.

Two short runs answer that, one with known-good input and one with known-bad input, and both go through the whole pipeline.

The first is an oracle: the reference answers themselves, or a variant that should score near 100%. For the tagging service, he can submit the correct genre labels as if they were the model's output.

The second is a null baseline: empty output, a constant answer, or the majority class. Here that could mean labelling every book with the most common genre.

Together the runs take minutes, and they catch most wiring bugs before those bugs cost a full pass against the Claude API.